The lead engineer at a chain of bakeries has two jobs on his list. The counters still run an old in-store Mercado Pago integration that needs moving to the Orders API, and the owners also want to sell a monthly bread plan with recurring billing.

Both jobs fall under `mp-integrate`, one of the skills in the Mercado Pago plugin for Claude Code. The skill is a wizard that covers ten products: Checkout Pro, Checkout API, Bricks, QR Code, Point, Subscriptions, Marketplace, Wallet Connect, Payouts and SmartApps. Subscriptions is the entry that matches the monthly plan.

Beyond those products, `mp-integrate` handles migration of legacy Instore integrations to the Orders API, which is the task waiting at the bakery counters. The plugin's single agent routes to this skill among its four.